A newsletter editor wants to experiment with typography but dislikes tools that open blank, where every setting must be filled in before anything appears. He asks what he would have in front of him at the start.

With the Playground plugin from the Claude marketplace, the starting state is already filled in. The plugin generates playgrounds, interactive explorers that each live in a single HTML file. According to its listing, each playground ships with a dark theme, sensible defaults and 3–5 named presets. It also has a live preview that updates instantly as the controls are adjusted.

The editor can invoke the skill with `/playground` followed by his typography question. He then begins from the defaults or one of the named presets, changes a control, and sees the preview update.